Leila's fintech startup has its own bot account and wants Claude's automated runs to use that identity. She has seen runs fail with "403 Resource not accessible by integration" and needs to know what to configure.

The Claude Code GitHub Action (anthropics/claude-code-action) solves that error with two inputs, `bot_id` and `bot_name`. They default to Claude's bot credentials, which avoids fetching user information from the API. With the default claude[bot], neither needs to be set. For a custom bot such as Leila's, both must be given: `bot_id` is the bot's GitHub user ID and `bot_name` is its username.

```yaml
- uses: anthropics/claude-code-action@v1
  with:
    anthropic_api_key: ${{ secrets.ANTHROPIC_API_KEY }}
    bot_id: "12345678" # Your bot's GitHub user ID
    bot_name: "my-bot" # Your bot's username
```

Leila replaces the two example values with her bot's own.